Dana works days as a paralegal and attends law school at night. She has little time, and she wants help studying, but she worries that an AI tool will hand her finished briefs and essays and leave her unable to produce them herself.

The Law Student plugin, listed in the Claude marketplace, is described with that limit stated outright. According to its listing, it drills students Socratically, meaning by asking questions, and it briefs cases, builds outlines, runs bar prep sessions tuned to the student's jurisdiction, grades IRAC (issue, rule, application, conclusion) practice and plans the study schedule. The listing says it does all this "without ever writing it for you." Dana can install it from the marketplace page at claude.com/marketplace/plugins/law-student with the "Add to Claude" link.